`--permission-mode <mode>` sets the starting permission mode for `claude remote-control`, the server mode of Claude Code's Remote Control feature, which makes local sessions usable from claude.ai/code or the Claude mobile app. `acceptEdits` is one valid value, and `manual` is accepted as an alias for `default`. Given a mode it doesn't recognize, the server stops at startup and lists the valid modes.

```bash
claude remote-control --permission-mode acceptEdits
```